**Worked example: two token requests, one granted and one refused**

An inventory team runs an MCP server at `https://mcp.inventory.example/mcp` and an OAuth authorization server with the issuer URL `https://auth.inventory.example`. Agents from a self-hosted Claude Managed Agents deployment reach the MCP server with access tokens, which the deployment obtains by signing a workload authorization grant and trading it at the authorization server.

The first request arrives under the JWT bearer grant type (RFC 7523). It carries the grant, which is a JSON Web Token (JWT), plus a `resource` parameter naming the MCP server and a `scope` parameter of `stock.read`. The authorization server works through it:

| Item | Finding |
|---|---|
| Signature | `ES256`, valid under the key set trusted for `iss` (`RS256`, `ES384`, and `ES512` are also allowed) |
| `typ` header | `oauth-wag+jwt`, following the Workload Authorization Grant draft specification |
| `aud` | holds `https://auth.inventory.example` |
| `exp`, `jti` | not yet passed, never seen before |
| `iss` with `agent_id` | names an agent that the deployment's operator listed |
| `resource`, `scope` | this agent can use that MCP server and can have `stock.read` |

Everything passes, so the server returns a short-lived bearer token whose audience only the inventory MCP server accepts. It issues no refresh token. Had `scope` been absent, the server would have checked the agent against its default scope.

The second request comes from the same deployment with a valid signature, but its `agent_id` isn't on the operator's list. The server refuses it. A matching `iss` is not enough, since the agent is named by `iss` and `agent_id` together. The server doesn't fall back on `sub`, which can change, or on any claim that agents share.